**Q: Our team wants every Claude Code session that changes code to run the tests before it wraps up. Is there some way to require that?**

The Test Enforcement pattern covers this case. It appears in "Common Hook Patterns", a reference file in the hook-development skill of Anthropic's plugin-dev plugin. The pattern attaches a prompt-based hook (a check written as instructions) to the `Stop` event with matcher `"*"`. The prompt says to review the transcript and, if the Write/Edit tools modified code, to verify that tests were executed. When none were run, it says to block with the reason 'Tests must be run after code changes'. The stated uses are enforcing quality standards and preventing incomplete work.

```json
{
  "Stop": [
    {
      "matcher": "*",
      "hooks": [
        {
          "type": "prompt",
          "prompt": "Review transcript. If code was modified (Write/Edit tools used), verify tests were executed. If no tests were run, block with reason 'Tests must be run after code changes'."
        }
      ]
    }
  ]
}
```